**Beginner question: can I just wrap the sample Python async tool loop in `input()` and keep chatting with Claude?**

It needs a change first. This Claude Messages API sample, which answers slow tool calls with a `running` result and sends outcomes later, sends one user message at the start:

```python
messages: list[MessageParam] = [{"role": "user", "content": "Run the tests of the api package and tell me what failed."}]
```

Its `add_results` function expects the last message to contain only tool results, and it rebuilds that message on that assumption. To accept more input, store the user's text apart from the results. Let `add_results` build each `user` message, with the text placed after the results. The loop also has to stop waiting when the user sends something, both during a held `wait` call and after Claude ends its turn.